**Q: So with Claude for Financial Advisors, Claude comes up with the recommendation and I just pass it along to the client?**

No, the roles are divided differently. In the Claude for Financial Advisors plugin, Claude gathers, organizes, summarizes, compares and presents information. The advisor is the one who exercises judgment, makes the recommendation and gives the advice. A meeting brief or a portfolio review from the plugin is therefore material for you to weigh, and the recommendation remains yours to make. The plugin's marketplace listing states the limit directly: "For financial professional use only; not investment, legal, or tax advice."